**Q: I'm new to gateways. Our custom model handles a million tokens, but Claude Code doesn't recognize its name. Is there a quick way to tell it the size?**

Yes. For a custom or gateway model with a 1M context window, append `[1m]` to the ID wherever you set the model. From your shell it looks like this:

```bash
claude --model 'my-gateway-opus[1m]'
```

Claude Code assumes a 1M window for an unrecognized ID that contains the suffix. One exception applies: if you turned off 1M context, you get the same window with or without `[1m]`, so the suffix changes nothing in that case. For a window of any other size, the `CLAUDE_CODE_MAX_CONTEXT_TOKENS` environment variable is the tool to use instead.